The name that the Anthropic Java SDK derives from a tool class may differ from the one a developer wants Claude to use. `S3Upload`, for instance, converts to `s3upload` under the default snake-case rules. The class can keep its Java name and still expose `s3_upload`, because an explicit tool name is taken verbatim. The annotation that supplies it is `@JsonTypeName`, placed on the class.

```java
@JsonTypeName("s3_upload")
static class S3Upload {
    public String key;
}
```